**Decision guide: status code or error type for Claude API failures?**

A failed Claude API request can be classified in two ways: by its HTTP status, or by its error type string, a name that the API gives to each kind of failure.

**Classify by status when the action follows from the number.** In most SDKs this means catching a per-status exception class. Go has no such classes. Its SDK reports all non-2xx responses as a single `*anthropic.Error`, so a status decision there means comparing that error's `StatusCode` field.

**Classify by type when you want named categories.** All `APIStatusError` subclasses expose the type string, so code can test a name in place of a number. The accessor depends on the language:

| SDK language | Accessor |
|---|---|
| Python | `.type` |
| TypeScript | `.type` |
| Ruby | `.type` |
| PHP | `.type` |
| Java | `.errorType()` |
| Go | `.Type()` |

Java and Go use method calls with different names, while the other four use a property.

**Know how names line up with statuses.** Returned strings include these:

| Type string | HTTP status |
|---|---|
| `"invalid_request_error"` | 400 |
| `"authentication_error"` | 401 |
| `"billing_error"` | 402 |
| `"permission_error"` | 403 |
| `"rate_limit_error"` | 429 |
| `"overloaded_error"` | 529 |

Suppose a team runs services in Python and Java and wants one set of error labels in its logs. Each service can log the type string, reading `.type` in the first and calling `.errorType()` in the second, and a payment problem then shows up as `"billing_error"` in both.